Another matter's files are off limits unless `Cross-matter context` is `on`. That rule applies once matter workspaces are enabled, along with two others: matter-specific context and overrides come from the active matter's `matter.md`, and outputs go into `~/.claude/plugins/config/claude-for-legal/commercial-legal/matters/<matter-slug>/`. Claude receives these directions from stakeholder-summary, the skill that writes business-facing contract summaries in the commercial-legal plugin of Anthropic's claude-for-legal GitHub repository.